Two teammates at an indie board-game publisher disagree. One says that workspace API keys survive when a member is removed from a Claude Console organization, so the rules-checker tooling is safe after their colleague leaves. The other points out that the colleague created the key in question inside the Claude Code workspace.

The second teammate has spotted the deciding detail. Workspace API keys generally continue to work after a user's removal, but the Claude Code workspace follows a different rule: each key there is bound to the member who created it and stops working when that member is removed from the organization.

Before the removal, the team should find everything that depends on keys the colleague created in the Claude Code workspace and move it to another key. New keys are made in the Claude Console, since the Admin API can't create them.